Managing a Zoom Events session from creation to deletion involves a distinct OAuth scope for each step. Creating one uses `zoom_events:write:session`, changing it uses `zoom_events:update:session`, and removing it uses `zoom_events:delete:session`. Reading splits in two, since `zoom_events:read:session` fetches one session's information and `zoom_events:read:list_sessions` lists sessions. Admin variants add `:admin`, as in `zoom_events:delete:session:admin`. The Sessions table of the Granular OAuth Scopes reference, included in the partner-built Zoom plugin in anthropics/knowledge-work-plugins, holds these five pairs.